DeepWideSearch is a search benchmark of 220 questions in 15 domains, each combining many-row collection with multi-hop retrieval. Anthropic used it to measure Claude Fable 5 at different levels of effort, the Claude Platform setting that trades cost for intelligence, with 3 runs per configuration on August 2, 2026. At `low` effort, Fable 5 took 4.5 minutes per problem. At its default effort, it took 7.9 minutes.